**Do Java tool functions receive raw JSON?**

*I was about to write code to deserialize the tool arguments in my Claude Java SDK tool and then return a plain `String`. Is that how `BetaRunnableTool` works?*

Neither step matches. Under the tool runner, the beta feature that executes your tools when Claude calls them, a `BetaRunnableTool` function gets input that is already parsed into an instance of your input class, so you read its fields directly. The return type is `BetaToolResultBlockParam.Content`. When the result is text, pass the string to `BetaToolResultBlockParam.Content.ofString()` and return what that gives you.

```java
@JsonClassDescription("Get the current weather in a given location")
static class GetWeather {
    @JsonPropertyDescription("The city and state, e.g. San Francisco, CA")
    public String location;
}

BetaRunnableTool getWeather = BetaRunnableTool.of(
    GetWeather.class,
    input -> BetaToolResultBlockParam.Content.ofString(
        "Weather in " + input.location + ": 20°C, sunny"));
```